Running a long-lived data-cleaning agent, Kofi notices that the server periodically summarizes the conversation. He never configured when that should happen, and he wants a rough idea of how large the conversation had grown each time.

In the beta Messages API (`POST /v1/messages`), this summarizing is compaction, and the default trigger is an input-token trigger of 150,000 tokens unless configured otherwise. While an input-token trigger is in effect, each `compaction` entry in `usage.iterations` closes a context that had reached at least that threshold. For Kofi's default setup, every such entry marks a context of 150,000 tokens or more.

The threshold is a lower bound rather than an exact size, since the context can exceed it by the final iteration's output and tool results. The entry's own token counts will not settle the question either, because they measure only the summarizing request and can be far smaller than the closed context.